**Two async jobs were going. Claude summarized the first one and stopped, without calling `wait` for the second. Did something break?**

Nothing broke. With async tools on the Claude API, ending the turn while a call runs is a normal part of the conversation. Claude does it, for example, to report on one call while another continues, or to answer the user.

Since Claude made no call to the wait tool, you have no wait call to answer. Wait in your own code until a running call has a result. Then send a `user` message with that late result, which is a `tool_result` block that reuses the original call's `tool_use_id`. The block can be the entire message. The exception is an empty response, whose `content` has no blocks: leave it out of `messages`, and note that this case has separate handling.